Setting `api.wif.workspaceId` in Anthropic's MCP tunnel Helm chart (Claude Platform, research preview) directs a newly created tunnel to a workspace other than the default. The setup component creates the tunnel in whichever workspace the federation rule targets, and with this key unset that is the organization's default workspace. The rule's service account needs to be a member of the non-default workspace.

```yaml
api:
  wif:
    federationRuleId: "fdrl_..."
    organizationId: "00000000-0000-0000-0000-000000000000"
    workspaceId: "wrkspc_..."
```